Fatima supports a research group that reaches Claude through a third-party provider. The provider lists its Fable model under its own ID, and she wants the short name that her researchers type in Claude Code to lead to exactly that ID.

The Claude Code variable `ANTHROPIC_DEFAULT_FABLE_MODEL` pins it. An alias is a short name that stands for a full model ID, and this variable sets the model ID that the `fable` alias resolves to. Fatima replaces the placeholder with her provider's ID:

```bash
export ANTHROPIC_DEFAULT_FABLE_MODEL="your-provider-fable-model-id"
claude
```

The variable has a second role that matters for her setup. On third-party providers, the value is also the ID that Claude Code recognizes as a Fable model for automatic model fallback. To keep the pin across sessions, she adds the `export` line to a shell profile such as `~/.bashrc` or `~/.zshrc`.